**Troubleshooting Claude Code hooks: questions and answers**

*A hook was just added by editing the settings file, and nothing happens. Why?*
Claude Code requires direct edits to hook configuration files to be reviewed in the `/hooks` menu before they take effect. The check exists to stop malicious code from silently adding hooks, since hooks run arbitrary shell commands with the user's permissions. Approved hooks keep that permission level.

*Why does a hook for Bash never trigger?*
The matcher, the string that filters which tools trigger a hook, may be at fault. Matchers are case sensitive, so `"bash"` does not match the Bash tool. Tool filtering also works only on PreToolUse, PostToolUse and PermissionRequest hooks.

*Why does a hook react to writes but not edits?*
`"Write"` matches only the Write tool. `"Write|Edit"` covers both, and `"*"` or an empty string covers all tools.

*How can a hook that fires too broadly be narrowed?*
An argument pattern such as `"Bash(npm test*)"` matches specific command arguments. Model Context Protocol tools use patterns in the format `"mcp__memory__.*"`.

*The script failed, yet the action went ahead. What happened?*
Exit code 2 is the blocking error: it prevents the action and uses stderr as the error message. Exit code 0 means success, with stdout processed for JSON or added to context. All other codes are non-blocking errors, and their stderr is shown in verbose mode.

*Where is the record of what Claude did?*
In the transcript files, which Claude Code writes without setup. Each hook receives a `transcript_path` field pointing to a JSONL file with the full session history, and a SessionStart hook can use `jq` to append that path to `~/.claude/sessions.log`.